**Plan: pin our plugin during a release freeze, then unpin so uploads go live automatically again. Will that work?**

The first half works and the second does not. In the Claude Enterprise Plugins API, you pin by choosing the version members are served:

```http
POST /v1/organizations/plugins/{plugin_id}

{"served_version_id": "<the ID of the version you want served>"}
```

Send it even if that version is already served. On a plugin that is already pinned, the request sets the pin through the API, however it was set before. From then on, each upload is stored without being served, so members stay on one version while new builds are checked.

A plugin cannot be unpinned. Every later build that you want served has to be promoted with the same request and the new version's ID.